**Advisor (Claude Code)**

The advisor in Claude Code is a second model that Claude consults while it works on a task. It is typically stronger than the model doing the work. Claude turns to it at key moments, for example just before committing to an approach. The advisor is deprecated, and it turns off starting in January 2027.